**Diagnosing a Claude Code setup: two entry points**

When you only want to inspect your Claude Code installation, read-only and with no session started, type `claude doctor` in your terminal. When you want problems diagnosed and possibly repaired, use the checkup inside a session by entering `/doctor` at the Claude Code prompt. That in-session checkup shows you what Claude found before any fix, and nothing is changed until Claude has asked you to confirm.